A draft pull request, one from a fork, or one that follows the repository's template is something you create by hand before Claude Code takes over. The same manual route applies wherever Claude Code's `/ship` command doesn't push on your behalf. It takes three steps. First, commit to a non-default branch and run `git push -u origin <branch>` in a shell. Second, create the pull request on the host. Third, return to the Claude Code prompt and choose a command: `/ship` if the change still needs Claude's review, and `/steward` if that review is already done.